**Every visitor gets a clean slate**

A museum's developer, Ingrid, is building a question-answering kiosk on the Claude API. A colleague suggests letting the agent save notes between conversations because their other agents do. Each visitor, though, is a different person with an unrelated question.

If every session should start fresh, skip the memory tool. That tool lets an agent write notes to persistent external storage under `/memories` and use them across sessions. On the kiosk it would carry cross-session state that Ingrid doesn't want, such as one visitor's interests lingering into the next conversation. A user-facing chatbot whose conversations should be independent has no need for such persistence.

The other two context-management primitives, compaction (summarizing long history) and tool-result clearing (dropping re-fetchable tool output), are separate decisions. Ingrid adds one only if her workload has the problem it solves.